**Questions and answers: what Figma reported from using Claude**

These answers draw on Anthropic's case study of Figma, whose Claude-powered product Figma Make creates interactive prototypes or apps from descriptions or existing Figma designs.

**Who can build prototypes, and how fast?**
Designers, developers and product managers create working prototypes or apps in minutes without writing code, which the case study listed as a key result. Holly Li, product manager for Figma Make, said a new product flow took her five minutes to prototype. She said that doing it alone, without design and engineering support, would previously have been impossible for her.

**What other results were listed?**
There were three more. Automating time-consuming tasks lets teams explore more design and product ideas. Non-designers can visualize ideas, so more people join the design process. Claude Sonnet, with no version given, consistently delivered on code quality, design intent and speed.

**Is there an example involving existing code?**
Li offered one from her own website, which she built after 30 hours of teaching herself React. She said: "With Claude, I refactored and improved all that code in a single day, adding features I'd always wanted but couldn't implement myself."

**What did early users do with Figma Make?**
One designer prototyped a startup idea over a weekend and impressed a VC (a venture capital investor) with a fully functional demo. Another user revived a long-shelved concept, and making it interactive got the company discussing it again.

**What did Figma say about visual quality?**
An engineer for Figma Make said earlier AI models were intelligent but "definitely lacked taste, they lacked character," and produced rather flat designs. Since Anthropic came along, the engineer said, there are "both intelligent models and models with taste."